**A closed code still collecting costs**

During review, an internal auditor at a software company notices Claude spend under a code that finance closed in spring. He assumed Claude would confirm that codes are valid and fit the work.

It does neither. Project and chat tags on Claude Enterprise are self-reported: people choose the project or tag for their work, and Claude doesn't check that the work belongs to it. Setting a tag to "Predefined values only" limits users to the organization's list, which an Owner maintains, but the values on that list aren't checked against finance systems.

The Spend by tag report therefore reflects what users selected. Matching those codes to the ledger, and confirming that work was assigned correctly, remains a step in the company's own process.